Someone who wants to study MCP server development and finish with a completion badge can look to Claude Academy. The badge sits at the very end of the course outline, after a single quiz that is set to take 15 minutes. No other quiz appears along the way, so this one quiz is the only graded checkpoint listed between the lessons and the badge. The Claude Academy course with this structure is titled "Build an MCP server".